**Q: Does Zero Data Retention cover multiagent sessions in Claude Managed Agents? I figured transcripts disappear once the agents finish.**

They don't disappear on their own. Sessions in Managed Agents are stateful resources, and a session's transcript persists until you delete it. Finishing the work does not remove it.

As for Zero Data Retention (ZDR), multiagent orchestration, the beta feature that lets one agent coordinate others in a session, is not eligible. A single exception exists: self-hosted Managed Agents under Legacy ZDR. Outside of that case, ZDR does not apply to the feature, and removing a transcript is an action that you take yourself.